# Handoff memo: what you are getting from this eval, and what you asked to add

**To:** product lead. **Re:** results for the contract-drafting app built on Claude, evaluated with the claude-api skill.

**What to open.** Start with `report.html`. The raw JSON behind it is working data and is not how results are presented. Your laptop has `node`, so the report builder runs there. The staging box has neither `node` nor `bun`, and on that machine the deliverable is a markdown table derived from `results.jsonl`, with trace file paths alongside it. Its columns are case, split, and each variant's mean on the primary metric over reps whose status was ok. Those values are the same ones that `trajectory/scores.tsv` would contain. We do not write an HTML index by hand to fill that gap.

**The dashboard you requested.** We will build it as an additional page next to the report. Extra pages such as a chart, an on-page diff or a dashboard follow the "Pages beyond `report.html`" rules in the skill's `shared/evals/report/SCHEMA.md`, and they never take the report's place.

**The older results in a different layout.** That same schema file is the field reference for results that arrive in another shape. A custom adapter is an option only with the full viewer (`build-report.mjs`); the lite report does not offer that feature.

**Why the drafts do not preview.** The app writes docx files. In the full viewer, docx and pptx attachments fall under kind `file` and appear as a download chip. Size also affects what is embedded: paths under roughly 2 MB are inlined into `report.html`, while bigger ones stay as download links. If you open the lite report instead, expect no attachment rendering at all, only links to the trace files.